**My understanding is that Anthropic's lesson plan skill gives elementary students handwriting lines by default but older students get them only on request. Have I got that right?**

Yes, with the condition that lines go only under full-sentence answers. In the `k12-lesson-plan-creation` skill, those answers get handwriting lines by default in K–5. From grade 6 up, lines appear where the teacher asks for them or where `lesson.json`, the file holding the lesson's content, marks the answer box like this:

```
ruled: true
```

Students do math work in open space. A math task whose answer is a written response, however, follows the regular rules for handwriting lines. Whenever lines are drawn, they must all be the same distance apart.